Three to six months ahead was the horizon that one company said it had tried to build for. The reasoning was that a team playing catch-up, building for whatever is available today, might find it is already too late when its work ships. The company was Ramp, and the explanation came from its Chief Technology Officer, Rahul Sengottuvelu, while he was talking with Boris Cherny for the Office Hours series.